Marisol runs IT for a small design agency, and she wants one Go program to handle every step of asking new hires to join the company's Anthropic organization: send the request, check on it, see all of them, and withdraw one. Until now she has kept a folder of hand-written HTTP calls.

The Anthropic Go SDK (anthropic-sdk-go) covers this with the beta service `client.Beta.Organization.Invites`, which manages organization invites. It has four methods, each mapped to a path under `/v1/organizations/invites`:

- `New` creates an invite: POST /v1/organizations/invites
- `Get` retrieves one: GET /v1/organizations/invites/{invite_id}
- `List` returns a page of them: GET /v1/organizations/invites
- `Delete` removes one: DELETE /v1/organizations/invites/{invite_id}

Each of Marisol's four steps becomes one method call on the SDK client. Every method takes a `context.Context` first and returns an `error` as its second value.